**What is `BetaJSONSchemaOutputFormat()` for? It turned up while I was reading our Go code that calls Claude, and I can't tell whether I need it.**

It is the Claude Go SDK function that transforms a JSON schema written as a map, for use with structured outputs (the feature that makes Claude's response follow your schema). You need it when you want the SDK to transform the map schema for you. One condition applies: it is used on the beta API.

The standard request puts the map directly into the output config:

```go
OutputConfig: anthropic.OutputConfigParam{
	Format: anthropic.JSONOutputFormatParam{Schema: schema},
},
```

With `schema` as a `map[string]any` on that route, set `additionalProperties` to `false` on every object and remove unsupported features yourself, since those return a 400 error.